**Repository scopes on tokens for the MCP Registry**

Repository scopes are not needed on a GitHub Personal Access Token used to authenticate to the official Model Context Protocol (MCP) Registry, which is currently in preview. This holds for both classic and fine-grained tokens, because the registry never reads or writes the publisher's code. For organization publishing, what the token does need is a way to read the organization role: `read:org` on a classic token, or Organization permissions → Members → Read-only on a fine-grained one.